An architect is drawing the cloud layout for a new property-management assistant on Amazon Bedrock. Landlord-facing requests will be tagged per customer, while staff will use Claude for internal experiments and support drafts. One box on the diagram, or two?

Two. The per-customer tags are user profile IDs, which let Anthropic tell end customers' traffic apart. On Amazon Bedrock and Claude Models on Google Cloud (Google managed), each AWS account or Google Cloud project that sends those IDs has to be linked, so the landlord-facing account gets linked. The company's own usage belongs in a separate account, which needs no link.

The link target matters as well: it goes only to the Anthropic organization that creates the user profiles. The company can't unlink an account itself, and an account that already has access of its own calls for asking the Anthropic account team first.